The Mythos line of Claude models began with `claude-mythos-preview`, which was available by invitation only. Claude Mythos 5 succeeded it, Claude Mythos 5.1 came next, and Claude Mythos 5.2 is the latest. For rate limiting, the three numbered releases are grouped: Claude Mythos 5, Claude Mythos 5.1 and Claude Mythos 5.2 share one combined limit on Claude Platform.